Suppose a Claude Platform organization has three workspaces, and recording of Anthropic staff views of its content is on for just one of them. The other two produce no such records in the Compliance API Activity Feed. All three are included once Anthropic enables the capability at the organization level, which extends it to every workspace. The capability in question is Access Transparency.